**My loop follows workflow runs in a Managed Agents session and just hangs after an idle with `budget_reached`. Shouldn't it have exited?**

A Claude Managed Agents (beta) loop that breaks only on `end_turn` with no open workflow run keeps waiting at every other `session.status_idle`. Handling `budget_reached` and `retries_exhausted` is your code's job, and the idle branch is where it goes. In Python, with `open_runs` as the set of open run IDs:

```python
match event.type:
    case "session.status_idle":
        if not open_runs and event.stop_reason.type == "end_turn":
            break
        # Handle budget_reached and retries_exhausted here.
```

That fragment belongs inside `for event in stream:`. A run that ends while the session is paused at its budget gets the agent's follow-up turn only after you raise or remove the budget. `retries_exhausted` means the agent gave up on an error, so don't count it as done.